**Which allowlist governs a marketplace added for everyone**

Once groups in an organization receive different server-managed settings for Claude Code, more than one configuration can hold an allowlist of marketplace sources. A plugin marketplace added for the entire organization still needs a single list to be compared with. claude.ai takes that allowlist from the catch-all configuration, which is named **Everyone else**.